**Managed marketplace policy applies on every refresh**

Claude Code's managed marketplace policy, which an administrator sets with `strictKnownMarketplaces` (allowlist) or `blockedMarketplaces` (blocklist), is checked each time a marketplace refreshes. It isn't limited to the moment a marketplace is first added. A marketplace is a catalog that Claude Code installs plugins from, and one that you added before the policy became more restrictive stops refreshing too.